In a kitchen drawer, a freelance illustrator keeps blood test printouts, a handwritten letter from a specialist and old prescriptions. Her laptop holds PDFs, scans and a symptom diary. She can never find the one result she needs, and she wonders whether the data from her fitness watch could join the rest.

Health Data Avatar (HDA), a plugin in the Claude marketplace, addresses the scattered records. According to its listing, HDA helps users securely collect, structure and search their medical data across lab results, handwritten letters, prescriptions, PDFs, scans, clinical notes and health journals. Her printouts, letter, prescriptions, files and diary all match those types. The watch has to wait: the listing names wearables and apps as sources arriving "soon". She can add the plugin with the "Add to Claude" link on its marketplace page.